Sending notifications, listening for global shortcuts, and creating always-on-top windows are examples of common features that Anthropic describes as ones Claude can tightly control. A desktop app built from a Claude artifact can ask to use features of this kind. In Claude's "Install as app" feature for Mac and Windows, the level covering these requests is named "App permissions."